**If I point Claude Science at a folder on my computer, it's read-only, right? I'd like it to see my data without attaching each file.**

Not in the virtual machine, where Claude Science runs code by default on a Mac or Windows PC. Code there can read, save, and overwrite files in a folder you add. Once you allow deleting in that folder, the code can also delete files permanently.

To add one, select **+** in the message box, then **Add folder**. Saving needs Claude desktop app version 19.9903.1 or later.

Read-only access applies in a different mode. With **Run directly on this Mac** turned on for an Apple silicon Mac, code can read folders you add but can't change them.